**Flash cards: legacy interleaved thinking in the Anthropic Python SDK**

These cards cover manual extended thinking (`thinking={"type": "enabled", "budget_tokens": N}`) on the Claude API combined with interleaved thinking, in which Claude thinks between tool calls.

**Card 1. Which method sends the `interleaved-thinking-2025-05-14` header?**
The beta client's method, with the header name in the `betas` list. Here `client` is `anthropic.Anthropic()` and the two tool variables hold tool definitions:

```python
response = client.beta.messages.create(
    model="claude-sonnet-4-6",
    max_tokens=16000,
    thinking={"type": "enabled", "budget_tokens": 10000},
    tools=[calculator_tool, database_tool],
    messages=[{"role": "user", "content": "Total revenue for 150 units at $50 each?"}],
    betas=["interleaved-thinking-2025-05-14"],
)
```

**Card 2. What caveat applies to that model?**
The header works on Claude Sonnet 4.6 but is deprecated there.

**Card 3. Could `budget_tokens` be 20000 in that request?**
Yes. Interleaving makes the budget cover all thinking blocks of an assistant turn, which is the full tool-use loop, so it can exceed `max_tokens`. Without interleaving it has to stay under `max_tokens`.

**Card 4. Can the request force a tool call?**
No. Manual mode supports only `tool_choice` of `{"type": "auto"}` (the default) or `{"type": "none"}`.

**Card 5. How is the response read?**
By block type, since `thinking`, `tool_use` and `text` blocks can all appear:

```python
for block in response.content:
    match block.type:
        case "thinking":
            print(f"Thinking: {block.thinking}")
        case "tool_use":
            print(f"Tool call: {block.name}({block.input})")
        case "text":
            print(f"Response: {block.text}")
```

**Card 6. Which attributes describe a tool call?**
`block.name` identifies the tool, and `block.input` holds its arguments.